# Worked example: reading a response that used a container

A developer sends a request to `POST /v1/messages` in the Claude Messages API, and the model uses code execution. The excerpt below shows selected fields of the returned `Message`, with placeholders in angle brackets.

```json
{
  "type": "message",
  "id": "<message id>",
  "container": {
    "id": "<container id>",
    "expires_at": "<date-time>",
    "skills": [
      {"type": "custom", "skill_id": "<skill id>", "version": "<skill version ID>"}
    ]
  },
  "content": [
    {
      "type": "server_tool_use",
      "id": "<call id>",
      "caller": {"type": "direct"},
      "name": "code_execution",
      "input": {}
    }
  ]
}
```

Start at the top level. The value `"message"` in `type` never varies for this object. The `id` uniquely identifies it, and because ID format and length may change over time, the developer stores it without validating a prefix or a character count.

Next comes `container`, which is non-null here because code execution is a container tool. Its `id` identifies the container used in the request, and `expires_at` is the date-time at which that container will expire. The `skills` field lists the skills loaded in the container and can also be null.

This container loaded one skill. An entry's `type` is either `"anthropic"` or `"custom"`, `skill_id` identifies the skill, and `version` is the resolved version as a string of 1 to 64 characters. For a custom skill, that version is a skill version ID.

Finally, the call itself is a `server_tool_use` block with an `id`, a `caller`, an `input` map and a `name`. The name in this example is `code_execution`. The full set of possible names also includes `bash_code_execution`, `text_editor_code_execution`, `web_search`, `web_fetch`, `tool_search_tool_regex` and `tool_search_tool_bm25`.